An individual user on a Claude Team or Enterprise plan starts with memory off and must turn it on themselves. Whether it is available to them is a decision for their admins, who control availability in Organization settings. These rules apply to Memory, the Claude feature that works across chat and Cowork in the cloud.